**We're choosing between building on the Claude API, handing staff claude.ai, or using Claude Code. Is Skill support identical everywhere, so it doesn't affect the decision?**

It isn't identical. Agent Skills are directories of instructions and optional scripts that Claude uses automatically when relevant, and they come in two kinds: pre-built Skills from Anthropic for PowerPoint, Excel, Word and PDF work, and custom Skills that you write.

The Claude API handles both kinds, and claude.ai does too. Claude Code is the exception: it runs custom Skills, but the four pre-built document Skills are not available there. Claude Managed Agents can use Skills as well. If your plan leans on Anthropic's ready-made document Skills, Claude Code won't supply them.